**New regulation or changed practice: which skill applies**

An AI policy can fall behind for two different reasons: the law outside changes, or the organization's own practice changes. For incoming regulations, the skill to use is `reg-gap-analysis`. When the question is whether internal practice has drifted away from what the policy says, with external legal developments out of scope, the relevant skill is `policy-monitor`, part of the `ai-governance-legal` AI Governance plugin in the anthropics/claude-for-legal repository.